Priya leads a small backend team and has sketched what she wants from Claude Code: project rules that stick, a repeatable deploy routine, a link to an outside service and automatic linting. She knows roughly what each piece does, but she has been guessing at how to configure them.

Guessing is unnecessary, because every Claude Code extension feature has a dedicated guide containing setup instructions, examples and configuration options. Guides exist for CLAUDE.md, Skills, subagents, dynamic workflows, cross-session messaging, MCP, hooks, plugins and marketplaces.

Her list maps to four of them. The CLAUDE.md guide covers project conventions, the Skills guide covers reusable workflows such as `/deploy`, the MCP guide covers external services, and the hooks guide covers automated actions. For someone new to Claude Code, the recommended order is CLAUDE.md first, with other extensions added as specific needs come up.